The Remember plugin for Claude Code supports a persistent identity file, which the user defines. According to the plugin's marketplace listing, the file is there so that Claude maintains a consistent personality and consistent conventions across sessions. Defining one is optional, and it comes in addition to the plugin's automatic capture of sessions into tiered daily logs.